Beta headers need a cleanup in some migrations to Claude Opus 5.6. Remove the ones that Claude Opus 5.6 doesn't need from your Messages API requests. The migration checklist lists this step for four starting models: Claude Opus 4.7, Claude Opus 4.6, Claude Opus 4.5 and Claude Opus 4.1. It is absent for Claude Opus 4.8 and later Opus models and for the Sonnet models.